**Q: I've been told that a Claude Code slash command gets no tools at all unless I list them in its header. Is that how it works?**

That is mistaken. The header field for tools is `allowed-tools`, part of the command's YAML frontmatter, and it is optional. When you leave it out, the command inherits from the conversation's permissions, according to the frontmatter reference in Anthropic's plugin-dev plugin.

The field's stated purpose is to "Restrict or specify which tools command can use". You add it when a command needs a tool set of its own, for instance a read-only command:

```yaml
allowed-tools: Read, Grep  # Read-only command
```

A command file with no `allowed-tools` line, or with no frontmatter at all, still works and takes its permissions from the conversation.